**Q: I added a JSON schema to my Claude Agent SDK reviewer and print every text block, but my log is nearly empty. Is the run broken?**

Probably not. A structured-output run, one with `output_format` set, usually emits little prose and may narrate a line or two before its tool calls. In the Claude Cookbook's scheduled repository reviewer, a Python recipe pinned to `claude-sonnet-5`, both recorded cycles streamed only tool calls. The reviewer therefore logs findings from the reply's payload, `ResultMessage.structured_output`, rather than from streamed text. It also caps each printed block so that one long reply cannot flood a scheduled log, marking any cut line with `...`:

```python
TEXT_LOG_CHARS = 400

def clip(text):
    printable = "".join(char if char.isprintable() else " " for char in str(text))
    flat = " ".join(printable.split())
    return flat if len(flat) <= TEXT_LOG_CHARS else flat[:TEXT_LOG_CHARS] + "..."
```